The `Enabled` setting under `## Matter workspaces` in the practice-level CLAUDE.md controls the matter-workspace skill of the employment-legal plugin in Anthropic's claude-for-legal repository. When it is `✗`, the skill does not run. It instructs Claude not to raise an error, because the disabled state is the expected one for in-house users. Claude is to explain that workspaces are off and to suggest that anyone who works across multiple clients re-run the setup interview and select a private-practice setting:

```
/employment-legal:cold-start-interview --redo
```